A contractor inherited the codebase of a car-wash membership app, along with a comment calling the previous team's two-model setup "the most accurate there is." He wants to know where the claim came from.

It matches a dated result for an advisor pairing, where an executor model does the coding and consults an advisor model. On Anthropic's internal agentic-coding benchmark, a Claude Opus 5 executor with a pre-release snapshot of Claude Fable 5.1 as advisor ran August 24 to 25, 2026, with five attempts per task. It cost $6.21 USD per attempt and was the most accurate configuration measured at that time.

The claim holds only for that time and that snapshot. In September 2026, a Claude Opus 5.5 executor at `high` effort with the released Claude Fable 5.1 scored 90.1% for $2.92 USD per attempt. The contractor should retest newer models on his own tasks.